List Workspace Rate Limits is the Claude API endpoint `GET /v1/organizations/workspaces/{workspace_id}/rate_limits`, which returns the rate limits of one workspace. Besides `api.anthropic.com`, it can be called on Claude Platform on AWS and on Google Cloud (Anthropic managed). Each has a separate base URL and its own way to authenticate. AWS requests go to `aws-external-anthropic.$AWS_REGION.api.aws` and are signed with AWS SigV4. Google Cloud requests go to `claude.googleapis.com` and carry a Google Cloud access token as a bearer token.